**Porting a web tool configuration between SDK languages**

Moving an agent's web search and web fetch configuration from one SDK to another means respelling its fields. C# and Go code for Claude Managed Agents capitalizes every word, giving `AllowedDomains`, `BlockedDomains`, `MaxContentTokens`, `UserLocation` and `PermissionPolicy`. Java and PHP code starts with a lowercase word, giving `allowedDomains`, `blockedDomains`, `maxContentTokens`, `userLocation` and `permissionPolicy`. With the `managed-agents-2026-04-01` beta header, both sets correspond, in the same order, to `allowed_domains`, `blocked_domains`, `max_content_tokens`, `user_location` and `permission_policy`.